Someone reviewing a proposed policy redraft needs to know how far it can be trusted, and five labelled lines answer that. Whether citations were verified through the CourtListener research connector, or came from training knowledge and must be checked, falls under Sources. Coverage of the policy's sections falls under Read, and items marked `[review]` fall under Flagged for your judgment. Currency gives the rule status as verified or unverified, and Before relying comes last. Together they form the reviewer note in the memo written by `/regulatory-legal:policy-redraft`, a skill in Anthropic's claude-for-legal repository.